Jonas, a procurement specialist at a company on the Claude Enterprise plan, uploaded a vendor's ready-made workflow and tried it right away. It wouldn't run, and he suspected a faulty file.

The workflow is a third-party skill, a package that extends Claude with specialized knowledge and workflows, and his organization has skill scanning turned on. On the Enterprise plan with that setting on, every third-party skill a person uploads or edits is checked for malicious content before it can run. Most scans finish in about one to two minutes, so Jonas may only need to wait. Editing the skill later brings another check.

If the scan blocks the skill, waiting won't help. He can't use it until he fixes what was flagged and uploads it again.